The cold-start-interview skill of the ai-governance-legal plugin, published in Anthropic's claude-for-legal GitHub repository, gives Claude a firm instruction for its regulatory questions: "Do not assume any regulation applies." Claude is first to ask the user which regimes they think apply. It then researches the AI-specific regulations currently in effect or pending in the jurisdictions where the company operates, deploys AI, or has affected parties. The skill adds a warning about staleness: "This landscape changes quickly — verify currency."